**I never turned on any protection, and this workspace was imported. Why does the Anthropic Terraform provider refuse to destroy it?**

Protection isn't opt-in. The `deletion_protection` argument, which makes the provider stop with an error instead of destroying or replacing a resource, defaults to `true`. The default applies to imported resources, and to resources created by an earlier build of the provider.

`anthropic_workspace` is one of the types with this argument. Others include `anthropic_service_account`, `anthropic_federation_rule`, and `anthropic_skill`. To check a particular type, open its page on the [Terraform Registry](https://registry.terraform.io/providers/anthropics/anthropic/latest/docs), which shows the argument. Protection has to be turned off before your workspace can be destroyed.